The MCP Infrastructure Working Group, responsible for shared infrastructure and automation in the Model Context Protocol project, counts self-service as one of its success criteria. The criterion is met when maintainers and contributors can complete routine administrative tasks through self-service workflows. Approvals in those workflows are defined by project governance, and changing approval requirements is outside the Infrastructure Working Group's scope.